A museum is adding a conversational guide to its visitor app, built on Claude Opus 5. The curator wants an "About this guide" screen with a link where curious visitors can read how the underlying model was assessed for safety. The developer has been drafting a paragraph of his own from memory.

Anthropic publishes a document for this purpose: the system card. The Claude Opus 5 system card records the safety evaluations of that model and the deployment decisions made for it. It lives on anthropic.com, outside the developer docs, at https://www.anthropic.com/claude-opus-5-system-card.

The developer can drop his paraphrase and point the screen's link at that address. This card is about Claude Opus 5 specifically, so the screen should name that model next to the link.